A Zoom SDK or API name that is correct in one version may differ in another. Two practices address this drift: checking the current names against Zoom's docs or the raw-docs copies before a release, and writing down the fallback behavior for when API names or fields change between versions. Both come from the General Skill 5-Minute Preflight Runbook, part of the `general` skill in the partner-built Zoom plugin for Claude in the anthropics/knowledge-work-plugins repository.